Priya maintains a mobile game and spends her afternoons copying source files into a chat window and pasting suggestions back into her editor. A colleague mentioned Claude Code, and she wants guided lessons on installing it and seeing it work. The Claude Academy course "Building with the Claude API" includes a module titled "Anthropic apps - Claude Code and computer use". It has four lessons: Anthropic apps, Claude Code setup, Claude Code in action, and Enhancements with MCP servers. MCP stands for Model Context Protocol, which the preceding module of the course covers. Priya can go to Claude Code setup for getting started, continue to Claude Code in action, and take Enhancements with MCP servers last. The module sits just before Agents and workflows at academy.claude.com.